A water utility's developer has the ID of a recurring Cowork job and tries to pass it as a query parameter, hoping to get back only that job's cloud conversations along with a readable title.

The Compliance API remote session list, `GET /v1/compliance/apps/sessions/remote`, has no `scheduled_task_id` filter. He lists the sessions and selects them in his own Python code:

```python
matches = [s for s in sessions if s["scheduled_task_id"] == task_id]
```

`scheduled_task_id` (prefix `trig_`) identifies the task whose run started the session, and that task might no longer exist. It is `null` when no task is recorded, even if a task started or ran in the session, so `matches` can be incomplete. No session field carries the task's name or schedule, so the title has to come from somewhere else. The endpoint requires Claude Enterprise and the `read:compliance_user_data` scope.